**Q: I'm new to MCP and want my Python tool to tell the client something like "20 out of 100 done". What do I call, and what numbers does it want?**

Use `context.report_progress()`, a method on the `Context` argument that the Python SDK for the Model Context Protocol (MCP) automatically provides to tool functions. It takes the current value first and the total value second, so "20 out of 100" is written like this:

```python
await context.report_progress(20, 100)
```

Later in the same tool, once more of the work is finished, you call it again with a higher current value, such as `await context.report_progress(70, 100)`. The client receives each update through its progress callback and can show it as a percentage, a progress bar, or a printed line.